A security engineer runs Microsoft Entra ID with Conditional Access device and token-protection policies. Staff use Claude Desktop on 3P with Vertex AI through Workforce Identity, where the company's identity provider replaces a Google identity, and she needs the sign-in to meet those policies.

Setting `inferenceVertexWorkforceAuthFlow` (since version 1.25927.0) to `broker` runs sign-in through Web Account Manager on Windows or Company Portal on macOS, which can satisfy such policies. It does not work on Linux.

The broker flow needs Microsoft Entra ID, with the `issuer` in this form:

```json
{
  "inferenceVertexWorkforceAuthFlow": "broker",
  "inferenceVertexWorkforceOidc": {
    "clientId": "<desktop app client ID>",
    "issuer": "https://login.microsoftonline.com/{tenant-id}/v2.0"
  }
}
```

She replaces `{tenant-id}` with her tenant's ID and adds the redirect URIs from the "Register the Entra ID application" steps to the app registration.